**Walkthrough: a paper-scouting agent, one setting at a time**

The goal is a Claude Managed Agents agent (beta header `managed-agents-2026-04-01`) on `claude-opus-5-6` that searches only `arxiv.org`, gets results localized for a US user, and keeps long pages from filling its context. In the Python SDK:

```python
client = Anthropic()

agent = client.beta.agents.create(
    name="Paper Scout",
    model="claude-opus-5-6",
    tools=[
        {
            "type": "agent_toolset_20260401",
            "configs": [
                {
                    "name": "web_search",
                    "allowed_domains": ["arxiv.org"],
                    "user_location": {
                        "type": "approximate",
                        "country": "US",
                        "timezone": "America/Los_Angeles",
                    },
                },
                {
                    "name": "web_fetch",
                    "allowed_domains": ["arxiv.org"],
                    "max_content_tokens": 20_000,
                },
            ],
        }
    ],
)
```

**Domain lists.** Either tool accepts `allowed_domains` (the only reachable hosts) or `blocked_domains` (unreachable hosts). Here each entry uses the first. Adding `blocked_domains` beside it on the same entry would return a 400 `invalid_request_error` that includes `Only one of allowed_domains or blocked_domains may be set.`

**Location.** `user_location` is a `web_search` setting. It localizes results, and its fields are those of the Messages API `user_location` parameter. The `timezone` has to be a valid IANA time zone name such as `America/Los_Angeles`. The `country` has to be one that the search provider supports, or the API rejects it with a message ending in `user_location.country: not a country the search provider supports`.

**Content cap.** `max_content_tokens` is a `web_fetch` setting that limits how much fetched page content enters the context. The value must be a positive integer, so `20_000` is valid while `0` and negative numbers are not.

Both entries could also carry `enabled` and `permission_policy`, which this example does not set.